MCP (Model Context Protocol) integrations in Claude are not controlled by the network egress setting, which governs internet access for the code that Claude runs in its code execution and file creation sandbox. If MCP integrations are enabled, network communication remains possible through those connections whatever that setting is, and this includes file transfers with connectors. Organizations should therefore evaluate their MCP configurations separately.